**Running validate_asm.py in instrument-data-to-allotrope**

`scripts/validate_asm.py` is the validator that the `instrument-data-to-allotrope` skill, in Anthropic's bio-research plugin, tells Claude always to run on Allotrope Simple Model (ASM) output before delivering it to the user. The `--reference` option compares the output to a reference file, and `--strict` treats warnings as errors.

```bash
python scripts/validate_asm.py output.json
python scripts/validate_asm.py output.json --reference known_good.json  # Compare to reference
python scripts/validate_asm.py output.json --strict  # Treat warnings as errors
```